Printing a travel plan from Claude in Swift takes a model, a session, and one awaited call in Apple's Foundation Models framework:

```swift
let model = ClaudeLanguageModel(
  name: .sonnet5,
  auth: .apiKey(ProcessInfo.processInfo.environment["ANTHROPIC_API_KEY"] ?? "")
)
let session = LanguageModelSession(model: model)
let response = try await session.respond(to: "Plan a 4-day trip to Buenos Aires.")
print(response.content)
```

The development key is read from the `ANTHROPIC_API_KEY` environment variable, `respond(to:)` sends the prompt, and `content` holds the answer. Everything begins with the first statement, which creates a `ClaudeLanguageModel`, the entry point of the beta package Claude for Foundation Models.